**My cost tracker logs 0 input and 0 output tokens for every compaction request. I assumed the top-level `usage` fields always show the total. Is this a bug?**

It isn't a bug, and the tracker is undercounting. An on-demand compaction request on the Claude API (beta header `compact-2026-09-04`) is a Messages API request with the `compaction` parameter, and Claude answers it with a summary block and no reply. Since no reply was generated, the top-level `input_tokens` and `output_tokens` come back as zero. The tokens that the summarization call used appear under `usage.iterations`, in the `compaction` entry.

Change the tracker to add up the entries in `usage.iterations`. That sum tells you what the conversation consumed, while the top-level fields miss the summarization work.